**What an IAM role needs before Claude Code can call Claude Platform on AWS**

Two groups of permissions let an IAM principal invoke the Anthropic service in a workspace on Claude Platform on AWS, Anthropic's API with IAM access control: the `aws-external-anthropic` actions and the AWS STS actions that API calls depend on as well. The role to verify is the one tied to the AWS profile in use or to the runner that launched Claude Code. A principal without this permission is the likely cause when each Claude Code request ends in `403 Forbidden` or `AccessDenied`.